**Q: A colleague says `default_opus_model` in the Claude Security action is the fallback when Fable runs the scan. True? We also sit behind a model gateway.**

Your colleague is right. On a cloud provider, the Claude Security Plugin's GitHub Action uses Claude Opus 4.8, set through `default_opus_model`, as the fallback in a Fable scan. That fallback also covers auto mode's classifier, which checks the scan's commands. If the input is absent, the classifier falls back to an Opus model. For your gateway, set `default_opus_model` to the gateway's own name for Claude Opus 4.8.